**Checklist before submitting a 300,000-token batch**

*Before I ship this Go change: what has to be in place for a Claude message batch to accept `max_tokens` as high as 300,000? I'd hate to miss a piece.*

Three things are required in the Claude Go SDK. Create the batch through `client.Beta.Messages.Batches`. Name the `output-300k-2026-03-24` beta in the `Betas` field of `BetaMessageBatchNewParams`. Use a supported model, which rules out Claude Opus 5.6 and Claude Sonnet 5.6.

```go
params := anthropic.BetaMessageBatchNewParams{
    Betas: []anthropic.AnthropicBeta{"output-300k-2026-03-24"},
    Requests: []anthropic.BetaMessageBatchNewParamsRequest{
        {
            CustomID: "long-1",
            Params: anthropic.BetaMessageBatchNewParamsRequestParams{
                Model:     model, // a supported model
                MaxTokens: 300000,
                Messages:  msgs, // []anthropic.BetaMessageParam
            },
        },
    },
}
```

The requests use the `Beta` twin types as shown, and so do the later polling and results calls.